In a mock-interview simulator, Claude plays the hiring manager and is told to write `NEXT` when it wants the candidate to answer or `DONE` when the interview is over. Both words are set to halt generation, and the app must react differently to each one.

On the Claude Messages API, those halting words go in the request's `stop_sequences` list. When Claude emits one, the response has `stop_reason: "stop_sequence"`, and the separate `stop_sequence` field identifies which one fired. In Python:

```python
response = client.messages.create(
    model="claude-opus-5-6",
    max_tokens=1024,
    stop_sequences=["NEXT", "DONE"],
    messages=[{"role": "user", "content": "Interview me. Say NEXT after each question and DONE at the end."}],
)

if response.stop_reason == "stop_sequence":
    if response.stop_sequence == "DONE":
        print("Show the feedback screen")
    else:
        print("Wait for the candidate's answer")
```

The stop reason says that a marker ended the output; the companion field says which marker it was.